The user-research skill in Anthropic's Design plugin, from the knowledge-work-plugins repository, names four deliverables. A research plan covers objectives, methods, timeline and participants. An interview guide holds questions, probes and activities. A synthesis report presents themes, insights and recommendations. A highlight reel gathers key quotes and observations.